**Walk me through how one cached turn of a Claude agent loop is billed. I saw that writes cost extra, which worries me.**

Your request still contains the whole conversation, because prompt caching doesn't stop the resending. The bill has two parts. The prefix that's already cached is charged at the cache-read rate, a tenth of the input price or less (the exact rate differs by model), and it processes faster. Only the content that's new in this turn pays the cache-write rate, 1.25x the input price.

So the write premium lands on the new slice while the discount covers the repeated history. The cache's default lifetime is 5 minutes, and an agent loop's turns are seconds apart, so the discount applies to most tokens on every turn.